`required`, as a value of the `microsoftAuthBroker` key in Claude Desktop on 3P, makes sign-in to the local Microsoft 365 connector fail when the OS identity broker is unavailable, so the refresh token stays held by the broker. Deploy it only once every device that receives the configuration runs Claude Desktop 1.49585.0 or later. Earlier versions interpret `required` as `disabled` and fall back to browser-only sign-in. The value is unsupported on Linux, which has no broker.